An agent whose context window gets reset risks losing any progress it never wrote down. The Claude API warns Claude about this with a system prompt addition that opens with:

```text
IMPORTANT: ALWAYS VIEW YOUR MEMORY DIRECTORY BEFORE DOING ANYTHING ELSE.
```

The rest tells Claude to check for earlier progress with `view`, to save status, progress and thoughts as the task advances, and to expect a reset at any moment. The API inserts the text itself whenever the memory tool is listed in `tools`, so your application doesn't have to supply it. The text labels its steps `MEMORY PROTOCOL`.